Priya is in-house counsel at a logistics company, and most of her week goes to acquisitions. She has a short gap before a call and wants to know how long it will take to teach an assistant how her team runs deals.

The corporate-legal plugin in Anthropic's claude-for-legal repository does this through its setup skill, started with `/corporate-legal:cold-start-interview`. The M&A module, Part 2M, takes about 4–6 minutes and runs only if she picks M&A as an active module. It covers five areas: deal posture, diligence structure, issues memo format, sell-side specifics (asked only if she works sell-side at all), and the closing checklist and deal team briefing. Her answers are written to the `## M&A` section of the plugin config at `~/.claude/plugins/config/claude-for-legal/corporate-legal/CLAUDE.md`.